**Q: Can't the AI agent just add `--approve-harness` itself? It stopped and asked me after `runner-scaffold.mjs` quit with code 2, which feels like wasted time.**

The agent was right to stop. In the Claude API skill's `runner-scaffold.mjs`, exit code 2 on the first run is expected. It comes from the harness-integrity gate, a check that holds the runner until the harness files have been approved. The `--approve-harness` flag is reserved for the human user, and the AI agent is not supposed to pass it.

Run the script once yourself with `--approve-harness`, using `node` or `bun`. That records a sha of the runner, any lockfile beside it or in the directory it is run from, and `_state.json.harness_paths`. The first-run block then clears.